The Claude Code sandbox on Linux and WSL2 keeps empty files, such as `.bashrc` or `.gitconfig`, in your checkout while a sandboxed command runs. A message from `/ship`, the command that opens a pull request, can name these files even though you didn't create them. The sandbox needs them until the command ends, so don't stash, commit, or delete them before then. Stop the command, for example from `/tasks`, or wait for it to end, and the sandbox removes them. Remove leftovers yourself only if they stay after every sandboxed command has ended.